**My understanding is that the "crisis mindset" in Anthropic's Bio-Research plugin means admitting that a setback is a disaster which costs you time. Have I got that right?**

That is the attitude the plugin rejects. Its Adversity Response Planning skill defines the crisis mindset by contrasting two statements a researcher might make when trouble hits. The one it labels wrong is "This is a disaster that delays me". The one it labels right is "This is the crisis I've been waiting for—don't waste it".